**Q: Writing up how I used Claude on every deliverable sounds like extra paperwork. What do I get out of it?**

That write-up, called an AI diligence statement, does four jobs at once when it is done well. It builds trust, because your audience sees that you are thoughtful about how you use AI. It shows professional judgment, because it documents how you verified the output. It protects you, since there is now a clear record of your role in the final product. And it helps your organization learn: when AI use is visible, teams can develop shared standards for it.